**`gateway.config.*` in the MCP Tunnels Helm chart**

Fields under `gateway.config.*` in the Helm values for MCP Tunnels (private beta) are passed through to the config file of the MCP Gateway. The gateway is the Anthropic-provided component that terminates the inner TLS layer, validates upstream IPs and routes requests to your MCP servers. Three adjustments are common: `upstream.allowed_ips`, `log_level`, and `upstream.tls` for routes that use `https://`. For example:

```yaml
gateway:
  config:
    log_level: info
    upstream:
      allowed_ips:
        - 10.0.0.0/8
```